**Calling the Admin API over plain HTTP, no SDK. What shape comes back when I ask who's in a Claude Enterprise group, and how do I know there's more?**

`GET /v1/organizations/rbac_groups/{rbac_group_id}/members` returns an object with a `data` array plus `has_more` and `next_page`. Every entry in `data` includes the member's `user_id` and `email`, and entries run oldest first. Use `has_more` to decide whether more members remain, never the length of `data`. The endpoint includes only current members of your enterprise's organizations, so a page may be shorter than the `limit` you asked for while `has_more` is `true`. A key with the `read:rbac_groups` scope can make this request.